**Approved calls that fail with a validation error on an older install**

Marguerite maintains a TypeScript agent for a small accounting practice. On her laptop, clicking "approve" lets the action run. On an office machine that hasn't been updated in a while, the same click ends with the tool call denied and a validation error.

Her Claude Agent SDK approval callback, `canUseTool`, returned `{ behavior: "allow" }` with no `updatedInput` field, which is the field that carries the input for the tool. Before v2.1.207, Claude Code rejected an allow result that omitted `updatedInput` and denied the tool call with a validation error.

If the office machine runs a Claude Code version earlier than v2.1.207, she can fix the symptom by including the field and passing the callback's `input` argument through unchanged:

```typescript
return { behavior: "allow", updatedInput: input };
```

With that line, the tool executes exactly as Claude requested.